Camille's sandboxed script fetches a restaurant page with an accented letter in its address over HTTPS, gets 400, and the connection drops. Anthropic's Sandbox Runtime (srt) was terminating the tunnel, that is, decrypting HTTPS in its proxy. Inside a terminated tunnel, with or without a `filterRequest` callback, a request the runtime's own HTTP parser refuses is answered 400, recorded as a violation, and ends the tunnel. The parser refuses a raw byte outside ASCII in the target, a space, or a malformed header. Her fix is to send `/café` as `/caf%C3%A9`.

Two other cases are answered 400 and recorded as violations in every `ambiguousRequestTarget` mode. One is a target that is not origin form, an absolute `http(s)` URI, or `*` for `OPTIONS`. The other is a target with bytes that are not UTF-8.